Must every PDF be base64-encoded before Java code sends it to the Claude API? No. The Claude Java SDK can also reference a document in two ways. A published annual report that has a link is described by that link:

```java
DocumentBlockParam.builder()
    .source(UrlPdfSource.builder().url("https://...").build())
    .build();
```

A document that sits in the Files API is described by its ID, held here in `id`:

```java
DocumentBlockParam.builder().fileSource(id).build();
```

The two forms differ in shape. The link needs a `UrlPdfSource` object inside `.source(...)`, while `.fileSource(id)` is a shortcut called straight on the `DocumentBlockParam` builder.